A user who churns a second time, 90 days later, might be placed back into a win-back sequence. That case illustrates a re-entry rule, which decides whether and when a person can go through a sequence again. Its counterpart is the exit condition: once a recipient completes the desired action, they are taken out, so "conversion" has to be defined for each sequence. Claude is instructed to set both by the email-sequence skill, part of the Marketing plugin in Anthropic's knowledge-work-plugins repository.